**Example: Claude reads main.py before editing it**

Reading `main.py` first is a concrete case of environment inspection, the practice of having Claude observe its environment when it works as an agent. In a terminal session, Claude reads the 31 lines of `main.py` to understand the current structure. Only then does it update the file, making 5 additions that add an `/items` route returning items. The initial read prevents errors and ensures that the modifications fit properly with the code already in the file.